**Virtual Humans and Generated Expression Data: The Synthesize Bio Plugin**

Synthesize Bio is a plugin listed in the Claude marketplace under the tagline "Generate gene expression from a virtual human". It lets Claude both generate and analyze gene expression data, and the starting point is a natural language prompt, meaning a request written in ordinary words. The data comes from what Synthesize Bio calls a "virtual human": the expression profiles are produced by a model.

That model is the Gene Expression Model, abbreviated GEM. According to Synthesize Bio's listing, a user describes any experiment and the platform uses GEM to generate realistic human expression profiles for it. The listing gives two sample descriptions. The first, "tumor vs normal lung tissue", compares two kinds of tissue. The second, "KRAS knockout vs control", compares a knockout of the KRAS gene with a control condition.

Two modalities, or types of data, are supported: bulk RNA-seq and single-cell RNA-seq. RNA-seq is short for RNA sequencing. The bulk form reports expression for a sample as a whole, while the single-cell form reports it cell by cell.

On the question of how the output may be used, the listing says: "You can use this gene expression data just as if you had done a laboratory experiment on human samples." This statement is Synthesize Bio's own claim about GEM's output, as is the description of the profiles as realistic. The listing directs readers who want to learn more about virtual humans and GEM to https://www.synthesize.bio/.